A screenwriting collaborator app has automatic summarizing turned on in the Claude Messages API. Its developer is about to write cleanup code that finds the summary in each response and slices off every earlier message before the next call.

That cleanup is unnecessary with threshold compaction, the beta feature (header `compact-2026-01-12`, edit type `compact_20260112`) that summarizes older context at a token threshold. The summary arrives in the response as a `compaction` block. The client's job is to append the whole response, including that block, to its messages. In Python:

```python
messages.append({"role": "assistant", "content": response.content})
```

On the next request, the API automatically drops all content blocks that come before the `compaction` block and continues the conversation from the summary. The app can send its message list with the old scenes still in it. Appending the full `response.content` is what keeps the block in the history.